Two separate update calls sit in a draft script for a library system's catalog-enrichment tool: one for safety data, one for transcripts, both pointing away from the same Amazon S3 bucket. The developer wonders whether both are needed and whether they can be merged.

Under Enterprise Frontier Safeguards (EFS, in beta), a workspace can refer to a customer-owned bucket in `inference_data_privacy.safeguards_storage` and in `inference_data_privacy.transcripts_storage`. A detach through the Admin API sets each field that names the bucket to type `internal`, and a single workspace update can carry both. In Python:

```python
import anthropic

client = anthropic.Anthropic()

client.beta.organization.workspaces.update(
    "wrkspc_01JwQvzr7rXLA5AGx3HKfFUJ",
    inference_data_privacy={
        "safeguards_storage": {"type": "internal"},
        "transcripts_storage": {"type": "internal"},
        "human_review": {"type": "enabled"},
    },
    betas=["efs-2026-10-01"],
)
```

The `human_review` entry turns Anthropic Human Review back on, since Anthropic might refuse a detach that leaves it off. Making `safeguards_storage` internal also takes the workspace off EFS.